After freezing when her Civil Procedure professor called on her, a student decides she wants practice that tests her before it offers any help.

Drill-me mode in the case-brief skill of Anthropic's claude-for-legal law-student plugin starts with one question before anything else:

> "You've read this case. What's the holding? One sentence."

If she can't state it, the skill has her read the case again, on the reasoning that a brief is a memory aid and not a substitute for reading. Once she gives the holding, the skill moves to the scaffold and asks her to state the facts, issue, reasoning and rule in turn. It tells Claude to push back on any statement that is thin or wrong.